**What goes in the `attestations` array on a library decision? I see entries on one accepted record and nothing on a later one for the same submission.**

In the Compliance API feed (`GET /v1/compliance/activities`), the optional `attestations` array on `org_library_submission_resolved` holds the legal attestations given with the decision on a skill or plugin submitted to the organization library. "safe_for_phi" is one example, and the array's elements are objects. It is empty when no attestations were given. It is also empty on a second accepted record, the follow-up written when publication completes after the acceptance. That explains what you saw: read attestations from the first accepted record for that `library_submission_id`.